**We're adding AWS and Google Cloud next to the Claude API. Can every environment share one Claude Opus 5.6 string?**

Most can. Claude Platform on AWS accepts the same ID as the Claude API, and so does Claude Models on Google Cloud in both its Anthropic managed and Google managed forms. Amazon Bedrock is the exception.

| Platform | Claude Opus 5.6 ID |
| --- | --- |
| Claude API | `claude-opus-5-6` |
| Claude Platform on AWS | `claude-opus-5-6` |
| Claude Models on Google Cloud (Anthropic managed) | `claude-opus-5-6` |
| Claude Models on Google Cloud (Google managed) | `claude-opus-5-6` |
| Amazon Bedrock (`bedrock-runtime`) | `global.anthropic.claude-opus-5-6` |

The two AWS rows differ, so note which service you call. In the Bedrock ID, the `global` prefix lets AWS route your requests worldwide.